Two data analysts at a workshop each finish with the same number of gems, and they argue over who comes out ahead. In Agent Battle, Anthropic's workshop on Claude Managed Agents, the rules settle it: the most diamonds wins, and the fewest tokens breaks ties. The analyst whose agent used fewer tokens ranks higher. Only the best single run counts, so several decent runs do not beat one strong one.

Neither of them steers the game by hand. Each participant configures an agent, meaning its model, system prompt, skills and MCP (tool connection) tools. Anthropic's cloud runs that agent, and it drives a Minecraft bot on the participant's own machine over MCP. Their scores come down to how each of them set up the agent.